testdino-manual-tests, the TestDino plugin skill for manual QA cases and suites, has a rule for updates: "preserve existing fields on updates by sending only the fields that should change." When Claude edits a case with `update_manual_test_case`, it is told to leave unchanged fields out of the request. A request to revise only the preconditions, for example, would send only the preconditions as the change.